If the memory store option is missing from the Claude Console deployment form, check which environment the deployment targets. The form does not currently offer memory stores when the target is self-hosted, even though such a deployment can use them; attach them through the SDK or the API instead. No such workaround applies to `github_repository` or `file` resources, which need a cloud environment. These rules govern scheduled deployments, the cron-driven beta feature of Claude Managed Agents, when they run in self-hosted environments.